**Q: We invite outside beta testers into a Slack channel as guests now and then. Can Claude go quiet while they're around?**

Yes. Set the channel's guest policy, which decides what Claude does while a Slack guest is in the channel, to `restrict`. In the Claude Tag API (beta, Claude Enterprise organizations only), it goes in the `settings` object:

```json
{"settings": {"guest_policy": {"type": "restrict"}}}
```

claude.ai calls this **Restrict**. While a guest is present, Claude answers nobody in the channel, your own staff included. The opposite choice, `{"type": "allow"}` (**Full access**), lets Claude answer. In channels shared through Slack Connect or across an Enterprise Grid, the policy's guest restrictions can apply even when no guest is there.